`agents/*.md` files define Claude Code subagents, each with its own prompt and tools. The YAML frontmatter at the top of such a file accepts these fields:

```
name, description, tools, disallowedTools, model, permissionMode,
maxTurns, autoCompactWindow, skills, mcpServers, hooks, memory,
background, effort, isolation, color, initialPrompt, omitClaudeMd,
experimental
```

The full list does not apply everywhere. Agents shipped in a plugin honor only a subset of these subagent fields.